Stronger frontend output does not require detailed technical instructions, Anthropic says. Targeted language that gets the model to think more critically about design axes such as typography and themes is enough. A prompt should neither hardcode logic, for example exact hex codes, nor stay so vague that it assumes shared context. Anthropic's term for this middle level is the right altitude, used in its context engineering article and again on November 12, 2025 in "Improving frontend design through Skills".